**Stream state of `subscriptions/listen`**

A `subscriptions/listen` stream, which delivers change notifications from a Model Context Protocol (MCP) server to a client, has state that is scoped to the request that opened it. Specification revision 2026-07-28 draws the practical consequence: if the underlying channel is lost, the client re-issues the `subscriptions/listen` request.